**Could a forced auto-update interrupt Claude in the middle of a task?**

*Curious how strict the deadline in `autoUpdaterEnforcementHours` is. Does Claude Desktop restart at that hour no matter what, and do updates always wait that long?*

Neither. Whether the key is set or unset, the forced restart holds off while Claude is mid-task on the device or while the update server doesn't answer. On macOS outside third-party deployments, Claude Desktop closes instead of restarting if the keychain is still locked and the device is locked or idle.

Updates also usually install before the window ends, after 10 minutes in which no window is in use and no task is running. The key applies only when auto-updates are enabled.